Outside the Claude API and Claude Models on Google Cloud (Anthropic managed), the server-side forms of refusal fallback are not documented, so the fallback model is declared on the client instead of on the request. With the Anthropic C# SDK, the platform's client receives a handler that lists the fallback, shown here on `AnthropicClient` with `claude-opus-4-8`:

```csharp
new AnthropicClient { Handlers = [new BetaRefusalFallbackHandler { Fallbacks = [new("claude-opus-4-8")] }] }
```

This route is closed to `claude-sonnet-5-5` requests that send `between_tools`. The handler type, `BetaRefusalFallbackHandler`, is found in `Anthropic.Helpers`.